A date such as 23 June 2015 shows the form expected on a clinical trial protocol: the day comes first, the month follows as a written word, and the year comes last, which is the international date format. Each version of the protocol should carry such a date along with its version number. The instruction is on the title page of the protocol template `FDA-Clinical-Protocol-Template.md`, in the clinical-trial-protocol skill of Anthropic's anthropics/healthcare GitHub repository.